Inter fonts, purple gradients on white backgrounds and minimal animations are what a landing page almost always gets when an LLM builds it with no guidance. For a customer-facing product, that sameness weakens brand identity, and people can immediately recognize the interface as AI-generated and dismiss it. Both claims are Anthropic's, made on November 12, 2025 in "Improving frontend design through Skills".